**Our provisioning system has its own IAM naming convention. Can the EFS storage roles follow it, and where do their policies come from?**

The names aren't yours to pick. For Enterprise Frontier Safeguards (EFS, in beta) customer-owned storage on Amazon S3, open the Claude Console's **Connect storage** dialog, go to the **Create in AWS** step and select **Your own tooling**. That option lists role ARNs. Create one role per ARN, with exactly the name the ARN contains.

The policies come from the CloudFormation template, which you download by selecting **CloudFormation** in the same step. Copy each role's whole trust policy and its permissions. For two roles, look for the permissions in separately named places: `TranscriptsRolePolicy` for `transcripts` and `ReviewRolePolicy` for `review`.